Claude Fable 5.2's SWE-bench Pro figures from Anthropic come from one run at `low` effort and one at `high`, over 463 problems, graded in containers with no network access. The Claude Fable 5.1 and Claude Opus 5.5 figures placed beside them were graded with network access, so the problem set is matched but the grading setup is not. Claude Fable 5.2's costs are estimates, because the metering was applied to each attempt's token totals instead of to each request separately.